`stop_reason`, read from the idle event, decides what the claude-quickstarts Slack bridge for Claude Managed Agents posts to the thread. Only `end_turn` posts the agent's reply. On `requires_action`, the bridge posts a warning that the agent is waiting on an approval nobody can give, rather than the half-finished preamble. Three more values also produce a warning: `budget_reached`, `refusal` and `retries_exhausted`.